**We'd like to rank Claude models by how much our Claude Code users consumed yesterday. What data do we get per model?**

Each Claude Code Analytics API record has a `model_breakdown` array with one entry for each Claude model used. An entry pairs the `model` identifier with four token counts (`tokens.input`, `tokens.output`, `tokens.cache_read`, `tokens.cache_creation`) and that model's `estimated_cost`:

```json
{
  "model": "claude-opus-5-6",
  "tokens": {
    "input": 100000,
    "output": 35000,
    "cache_read": 10000,
    "cache_creation": 5000
  },
  "estimated_cost": {"currency": "USD", "amount": 113}
}
```

For a ranking, request yesterday's UTC date in `starting_at`, fetch every page, then group the entries by `model` and add up the tokens or the cost. The cost `amount` is in US cents.